The internal-investigation skill of Anthropic's employment-legal plugin (claude-for-legal repository) asks at intake whether the company is a public employer, meaning a government entity, public university, or state or municipal agency, or is otherwise acting under color of state law. If so, it flags the matter for Garrity research. The skill explains that compelled statements in public-sector investigations have special use-immunity consequences and change how interviews must be conducted and documented.